**Approved but not yet applied, under review, or declined**

An approval from Anthropic in the Cyber Verification Program may not yet apply to a given Claude API user profile, the beta record of a platform's end customer. As long as nothing on that profile is `active`, this situation reads `pending`, the same value shown while an application or enrollment is being reviewed. A declined application or enrollment reads `rejected`. Both values appear in `programs.cyber.status`, whose parent `programs` object is left out under `user-profiles-2026-09-04` and earlier beta headers.